**Q: Setup went fine, but Claude requests now return a 400 saying our encryption key is "disabled or revoked." Where do I begin?**

That wording comes from `cmek_key_disabled`, an error for customer-managed encryption keys (CMEK). The full message is:

```text
Customer-managed encryption key is disabled or revoked. Re-enable the key to restore access.
```

The 400 means that your key management service refused Anthropic's call. First check whether the key is disabled. Next check whether Anthropic's access to the key was removed, comparing against the access shown on your provider's setup page. On AWS KMS, two more causes follow: a key policy that lists workspaces but not this one, and an IP condition that blocks Anthropic's outbound IP addresses. Fix the cause, and be aware that two limits apply when access returns.